**Bucket location and what EFS transcripts contain**

Bucket location affects the contents of transcripts under Enterprise Frontier Safeguards (EFS) on Amazon Bedrock. A platform that holds the S3 bucket puts it in the AWS account that makes the requests, because in any other account its transcripts can leave out its system prompt and tool definitions. When the end customer holds the bucket, the transcripts they receive leave out both. The platform then keeps the content of that customer's users out of the system prompt, since the customer's reviewers won't see it.